**New to this, so bear with me. If Anthropic Sandbox Runtime (srt) gives an agent read access to my Windows profile, does that include my browser and password manager data?**

That data is on the protected list of srt's Windows (alpha) profile read grant, so it is never granted and the sandbox group is denied on it. For browsers, the list names the `User Data` directories of Chrome, Edge and Brave in every channel, as well as Chromium, Vivaldi and Yandex Browser, plus Opera's directories. The profile directories of Firefox, SeaMonkey and Thunderbird are included. So are `EBWebView` directories found under `%LOCALAPPDATA%\<app>` and `%LOCALAPPDATA%\Microsoft\<app>`. The password managers covered are 1Password, Bitwarden, KeePass and KeePassXC.